**I gave `/claude-api hillclimb` a spending ceiling, so it's now optimizing my app for cost, isn't it?**

No. A ceiling caps what the loop itself spends. Making your Claude app cheaper is a separate goal that you select, and selecting it narrows the loop to a fixed order of levers:

1. Caching health
2. A prompt audit
3. A model × effort staircase walk
4. A prompt climb on the frozen model
5. A down-left re-probe
6. A registered joint confirm

The cost goal also brings pre-registered adoption gates and stopping rules specific to cost. With only a budget set, none of that applies, and the loop keeps pursuing whichever goal you chose, such as raising the headline metric.